# GPU conversion of Zoom video frames with OpenGL on Linux

The Linux Zoom Video SDK leaves drawing to the application. The Zoom plugin's guide in Anthropic's knowledge-work-plugins repository states that Linux lacks the Canvas API, so video arrives only through the Raw Data Pipe as YUV420 frames. Each frame has a luminance plane (Y) and two chrominance planes (U and V), and most interfaces need it converted to RGB.

Of the conversion methods that the guide compares, an OpenGL shader is the fastest and the only complex one. An SDL2 YUV texture is very fast, libyuv with SIMD is fast, and manual CPU conversion is slowest; those three are rated simple.

The guide's `OpenGLVideoRenderer` class implements `IZoomVideoSDKRawDataPipeDelegate`. Inside `onRawDataFrameReceived` it uploads each plane as its own `GL_LUMINANCE` texture with `glTexImage2D`. The Y plane uses the full width and height, while U and V use half of each dimension:

```cpp
glBindTexture(GL_TEXTURE_2D, yTexture_);
glTexImage2D(GL_TEXTURE_2D, 0, GL_LUMINANCE, 
            width, height, 0, GL_LUMINANCE, GL_UNSIGNED_BYTE, 
            data->GetYBuffer());

glBindTexture(GL_TEXTURE_2D, uTexture_);
glTexImage2D(GL_TEXTURE_2D, 0, GL_LUMINANCE, 
            width/2, height/2, 0, GL_LUMINANCE, GL_UNSIGNED_BYTE, 
            data->GetUBuffer());

glBindTexture(GL_TEXTURE_2D, vTexture_);
glTexImage2D(GL_TEXTURE_2D, 0, GL_LUMINANCE, 
            width/2, height/2, 0, GL_LUMINANCE, GL_UNSIGNED_BYTE, 
            data->GetVBuffer());

// Use shader to convert YUV to RGB on GPU
RenderWithYUVShader();
```

After the three uploads, a shader performs the YUV-to-RGB conversion on the GPU.

One setting belongs earlier, at initialization. YUV frames can be large, so the guide says always to use heap memory mode, for both video and share data:

```cpp
init_params.videoRawDataMemoryMode = ZoomVideoSDKRawDataMemoryModeHeap;
init_params.shareRawDataMemoryMode = ZoomVideoSDKRawDataMemoryModeHeap;
```